**`disableAgentView` and `CLAUDE_CODE_DISABLE_AGENT_VIEW`**

`disableAgentView` is a Claude Code setting that, when `true`, turns off background agents and agent view entirely.

```json
{
  "disableAgentView": true
}
```

Setting the `CLAUDE_CODE_DISABLE_AGENT_VIEW` environment variable is the other way to get that result. Administrators can enforce the change through managed settings. Agent view is the research-preview screen, opened with `claude agents`, for dispatching and managing background sessions.